**Glossary: the records available for Claude Enterprise activity**

**Activity Feed.** The Compliance API's event log for an organization. It keeps 6 years of activity, and an event can be queried within 1 minute after it happens.

**Compliance Access Key.** A key (`sk-ant-api01-...`) that the primary owner or an organization owner creates in claude.ai. With the `read:compliance_user_data` scope, one such key works for both session endpoint families defined here.

**Local session endpoints.** The Compliance API family for sessions that users run on their own machines or in Claude add-ins while signed in with a Claude Enterprise account. Cowork and Claude Code sessions are among them.

**Remote session endpoints.** The family for Cowork sessions that run in the cloud, Claude Tag sessions started in Slack, and sessions in the new projects experience. Coverage of Claude Tag and of the new projects experience is in beta.

**Claude Code cloud session.** A Claude Code session that runs on cloud infrastructure instead of the user's machine. Despite the word "cloud", it is not ordinarily a remote session: neither family returns it unless it belongs to a project in the new projects experience.

**OpenTelemetry logging (OTEL).** Telemetry from Cowork and Claude Code, sent event by event, as activity happens, to infrastructure that the organization runs. The Compliance API works the other way around: Anthropic retains a transcript per session, and the organization retrieves it afterward. Although OTEL is able to capture prompts and responses, Anthropic recommends the Compliance API for getting the content of Cowork and Claude Code sessions.

**Join keys.** The organization and user identifiers that OTEL events and Compliance API records have in common, which allow the two data sets to be joined.